To tell the Anthropic Terraform provider (public beta) which credential vault to look up, a configuration supplies that vault's unique identifier as a String. Vaults hold credentials that agents use during sessions, and the lookup is done by the `anthropic_beta_vault` data source. No other input is mandatory, since the schema lists exactly one required argument. The identifier goes in that argument, `vault_id`.

```hcl
data "anthropic_beta_vault" "credentials" {
  vault_id = "<unique identifier of the vault>"
}
```